A fallback credit retry (Claude Platform, beta) redeems a refusal's token on another model, and the API compares it with the refused request after parsing, so whitespace and key order are irrelevant.

- Must match: `system`, `messages`, `tools`, `tool_choice`, `thinking`, `cache_control`, `output_config`, `mcp_servers`, `context_management`, `container`
- May change: `model`, `max_tokens`, `stop_sequences`, `stream`, `metadata`, `service_tier`
- Must be removed: `fallbacks`

Limited exceptions exist for `thinking`, `output_config.effort` and `output_config.task_budget`.